**Do the preserved-thinking conditions apply to my setup at all?**

*I use compaction on demand, summarize the whole conversation, and wait for the result. Must I study the thinking rules?*

You can skip them. With compaction on demand (beta, Claude API), turns you keep after the summary retain their thinking on models with preserved thinking, provided certain conditions are met. Those conditions matter only when all of the following hold: the model has preserved thinking, you send thinking blocks back, and you either keep recent turns word for word or compact in the background. Your loop summarizes everything while the application waits, so the last requirement isn't met. Revisit the conditions if you send thinking blocks back on such a model and later adopt either option.